Sprint planning at a chain of bakeries has one vague ticket, "hook our own Google key up to the Claude ordering assistant," and Leila wants it broken into subtasks.

The feature is customer-managed encryption keys (CMEK) with Google Cloud KMS, and its Google Cloud portion splits into four subtasks in order:

1. Create a key ring, or pick one that already exists.
2. Create a key carrying the label `anthropic-org-<ORGANIZATION_UUID>` set to `true`, where the UUID is the Anthropic organization ID in lowercase.
3. Grant Anthropic's service account access to that key.
4. Retrieve the key's full resource name and pass it to whoever adds the key in Claude.

Leila's engineer can work through all four in the Google Cloud console or from a terminal with the gcloud CLI. Adding the key inside Claude comes afterward and deserves its own ticket.